**Q: So there's a template file on disk in the Email Agent Demo. How does that turn into a button I can press in the chat?**

The agent does it during the conversation by creating an action instance. In Anthropic's Email Agent Demo, an action template is a reusable TypeScript file that defines an operation and the parameters it accepts. An action instance is that template supplied with specific parameter values. The agent provides those values, and the instance appears as a clickable button in the chat. A payment reminder template, for example, might take an invoice number that varies per execution, and the agent would supply a particular number to create an instance. Clicking the button executes the operation with those parameters.